# How to Switch from the Old Road Trip Planner to the claude-quickstarts Version

These steps are for a developer who set up the road trip planner app for Claude Managed Agents, Anthropic's hosted agent runtime, while it was still in anthropics/claude-cookbooks and who now wants to use the version in anthropics/claude-quickstarts.

**1. Look for the hyphen.** The app's directory in claude-quickstarts is `roadtrip-planner`. The old name, `roadtrip_planner` with an underscore, belonged to the cookbook copy.

**2. Find the resource definitions.** The app's two agents, its environment (the sandbox that agents run in) and its vault are defined in YAML files under `agents/`.

**3. Create the resources.** Setup uses a shell script together with the `ant` CLI, a command-line tool:

```bash
./agents/setup.sh
```

The old `npm run setup` command no longer exists.

**4. Use the new configuration file.** The app reads its configuration from `.env`. Values kept in `.env.local`, the file that the old version used, belong to the earlier arrangement.

**5. Use the new ID names.** Resource IDs follow the pattern `CLAUDE_*`, as in `CLAUDE_VAULT_ID` and `CLAUDE_AGENT_ID`. They replace the names that followed the pattern `ROADTRIP_PLANNER_*`.

**6. Tear down with the matching script.** `npm run teardown` was removed along with `npm run setup`. Teardown is now:

```bash
./agents/teardown.sh
```